Service updates, communications and promotion of Services that may interest a person are among the reasons Anthropic may process data from a research study, survey, or interview. Anthropic regards promoting its Services and sending direct marketing as a legitimate interest. It also relies on consent when that is requested for a specific communication, and on contract when processing is necessary to perform a contract with the participant. The data concerned is termed Study Participation Data.